In Phase 6 of `earnings-preview-single`, the S&P Global plugin's single-company earnings preview skill, growth in EPS (earnings per share) uses the revenue growth formula: current quarter minus year-ago quarter, divided by the year-ago quarter. When the base-period EPS is negative, Claude writes "n.m." in place of a percentage. Segment growth is found by matching each business segment by name to the year-ago quarter, and a segment whose prior-year row is missing gets the note "y/y not available".